An operations engineer keeps a folder called `shared` in her project, and it is really a symbolic link to a directory elsewhere on her machine. Claude Code edits everything else in the project without asking, but it prompts when writing to `shared/config.yml`. The path looks like it's inside the project, so she is puzzled.

In Claude Code's `acceptEdits` permission mode, auto-approval covers only paths inside the working directory or `additionalDirectories`, and every path also passes through a symlink check. What counts is where the write resolves. Her file resolves to a location outside that scope, so Claude Code doesn't auto-approve it, whatever the path appears to say.

When the prompt appears, she can read it and approve the write if she does want the linked file changed.